# Worked Example: A Customer With a Renewal Date

Suppose a rep using the Common Room plugin, a partner-built plugin in Anthropic's knowledge-work-plugins GitHub repository, asks Claude to prepare for a meeting and does not name the call type. The account is an existing customer with a renewal date.

**Step 1: infer the type.** The call-types guide in the plugin's call-prep skill directs Claude to infer an unspecified type from context. An existing customer with a renewal date points to Renewal/QBR, where QBR stands for Quarterly Business Review. Other evidence would lead elsewhere. Support tickets with declining usage mean a Save call, expansion signals mean Expansion, a trial with early signals means Discovery/Demo, and an active CRM opportunity means Demo/Evaluation/Negotiation.

**Step 2a: prepare it as a Renewal/Retention call.** Here the aim is to secure the renewal and deal with any risk. The guide's checks cover the account's engagement trend, its open support tickets and the status of its champion. Value delivered is quantified with usage stats and outcomes, which serve as the justification for renewing. Risk signals are raised directly and proactively, with a retention offer on hand if needed.

**Step 2b: prepare it as a QBR.** The goal changes to reviewing progress, aligning on strategy and deepening the executive relationship. Analysis covers signal trends over 90 days and how broadly adoption has spread across teams. The presentation leads with business outcomes rather than feature usage and surfaces 1-2 surprising stats. The rep also brings a forward-looking agenda and goals for the next quarter.

One context therefore maps to two different preparations: the Renewal steps center on value delivered and risk, and the QBR steps center on outcomes and the coming quarter.